**Q: Who watches production in Anthropic's AI-native SDLC playbook?**

Agents do. In a traditional software development lifecycle (SDLC), humans watch production for bugs. The playbook's Maintain stage has agents monitor live deployments instead. When a control band is breached, the breach is diagnosed and written back into the loop as a new `intent.md`. That file is the artifact of the Plan stage and kicks off the development process, so a production problem starts another pass through the lifecycle. As with any other `intent.md`, the product owner reviews and corrects the agent-written file before it is committed.